The Decisions/ folder is the working folder in Claude Cowork's thread-to-decision workflow, which turns long threads and email chains into decision records. You keep this folder and give Claude access to it in the Claude desktop app. It holds the running decision log, for example a file named decision-log.md, and Claude adds each new entry to that log as threads are processed.